**Q: Our test runner is exposed to a Claude Managed Agents session as a custom tool. The tests finished. What does the Ruby call look like that reports "all passed" to the agent?**

A: Send a `user.custom_tool_result` event through the beta sessions API:

```ruby
client.beta.sessions.events.send_(
  session.id,
  events: [{
    type: "user.custom_tool_result",
    custom_tool_use_id: "sevt_abc123",
    content: [{type: "text", text: "All 42 tests passed."}]
  }]
)
```

`custom_tool_use_id` takes the `id` of the `agent.custom_tool_use` event that requested the run, and `content` is an array of blocks holding the output. The method name ends in an underscore.

One precondition applies before the tests even start. Check `evaluated_permission` on the requesting event: a call marked `deny` is neither run nor answered, and a call marked `ask` must be confirmed before your tool runs and its result goes back.